**Q: What kinds of servers go into `disabledMcpServers` in `~/.claude.json`? Only ones I added by hand?**

It covers more than those. `disabledMcpServers` is Claude Code's per-project opt-out list for these Model Context Protocol (MCP) servers:

- servers you configured yourself
- plugin servers
- servers your organization provides through managed settings
- the claude.ai connectors that Claude Code fetches itself
- built-in servers that default to on

Claude Code doesn't connect to a server listed there. If you disable a claude.ai connector with the per-project toggle in `/mcp`, Claude Code writes it to this list under its display name, for example `claude.ai Slack`. Built-in servers that default to off use the other list, `enabledMcpServers`.